**I filled in Auto mode rules on the Capabilities page of the Enterprise Admin Console, so Claude Code in our terminals is covered now, isn't it?**

It isn't. The **Auto mode rules** field applies to tasks and Code sessions in Claude Desktop. It has no effect on Claude Code in the terminal or in VS Code.

Putting Auto mode's deny rules (`autoMode`) in the JSON on the console's **Claude Code** page doesn't work either, because Claude Code ignores that key there. It also ignores `allowManagedPermissionRulesOnly` and `sandbox.filesystem.allowManagedReadPathsOnly` in that JSON. These three settings need managed settings on the computer, so keep managed settings beside the console if you can't do without them.